Passing a schema does not prove that Claude finished writing a tool call. A tool with a single string field, for instance, can receive a shortened value that Zod still accepts, and Claude's beta tool runner for TypeScript would have valid-looking input to execute. In a streaming loop the reliable signal is how the turn ended. After `finalMessage()`, a message holding a `tool_use` block is allowed through only if its `stop_reason` is `tool_use` or `pause_turn`, and in every other case the code breaks or throws before the tool runs.